**Our goal is zero Console clicks: every Claude federation rule defined in infrastructure as code, including one with `workspace:manage_tunnels`. Achievable?**

Not entirely. On the Workload Identity Federation (WIF) endpoints of the Admin API, a caller authenticated with OAuth may create or modify a rule only when its `oauth_scope` is `workspace:developer` or `workspace:inference`. Every other scope, including `workspace:manage_tunnels` and `org:admin`, has to be created or modified in the Claude Console. Switching credentials is no workaround, since these endpoints take only `org:admin` OAuth tokens and refuse Admin API keys. Plan for a split: provision the developer and inference rules from code, and handle the tunnel rule and any admin rule in the Console.